A language-tutoring app might use the Claude API in two ways. When a learner types a sentence and Claude replies, that is a conversational interaction, and it goes to `POST /v1/messages`, the Messages API. When the app has a large volume of practice exercises to generate and can let them be processed asynchronously, it can pay 50 percent less by submitting those Messages requests here:

```http
POST /v1/messages/batches
```

That endpoint is the Message Batches API.